**Q: Is the fallback list in Claude's SDK refusal middleware capped, and am I restricted to approved models?**

No on both counts. The list you give the beta client-side refusal fallback middleware can be any length and can name any model. Model choice does affect cost: a model that isn't among the permitted fallback models answers at its normal price, and you get no credit.

Each item has the same shape as an entry of the API's `fallbacks` parameter, and the middleware tries the items in order when a response has `stop_reason: "refusal"`. All SDKs that include the middleware take this option, and none provides a default list, so you supply one yourself. Passing an empty list switches the middleware off.